# How to pull effective spend limits for a Claude Enterprise organization

The List Effective Spend Limits endpoint, one of the Claude API's beta organization endpoints, reports the spend limit that actually applies to each member and how much that member has spent so far in the period. It works for Claude Enterprise organizations only. A Claude Console organization that calls it receives HTTP 400 with the code `organization_type_not_supported`.

**1. Send the request.** The call is a plain GET with no body, and every query parameter is optional:

```bash
curl https://api.anthropic.com/v1/organizations/spend_limits/effective \
    -H 'anthropic-version: 2026-10-21' \
    -H "Authorization: Bearer $ANTHROPIC_API_KEY"
```

The key travels as a Bearer token in the `Authorization` header.

**2. Open the envelope.** An HTTP 200 reply is a JSON object with two top-level fields. `data` is the array of spend summary rows, and `next_page` is an opaque cursor, either a string or `null`.

**3. Read the rows.** There is one row for each member and period pair that resolves to a limit. Every row has nine fields:

- `actor` identifies who the row is about.
- `amount` is the effective limit, and `currency` is its unit.
- `period` is `daily`, `weekly` or `monthly`.
- `period_to_date_spend` is the spend so far in that period.
- `scope` and `source` are scope objects, and `source` shows where the limit was inherited from.
- `spend_limit_id` identifies the limit.
- `auto_raise` describes an automatic raise, or is `null`.

**4. Fetch the next page.** Pass the `next_page` value back as the `page` query parameter. Pages count members rather than rows, with 20 members by default, so one page can hold more than 20 rows.